One plain string and two content arrays make up the conversation when Anthropic's cURL tool-use example returns a result to `claude-opus-5-6`. The string is the user's question, "What is the weather in Paris?", and it comes first. Next is the assistant array, where the text precedes the tool call:

```json
[{"type": "text", "text": "Let me check the weather."},
 {"type": "tool_use", "id": "toolu_abc123", "name": "get_weather", "input": {"location": "Paris"}}]
```

Last is a user array with the tool's output:

```json
[{"type": "tool_result", "tool_use_id": "toolu_abc123", "content": "72°F and sunny"}]
```

This user, assistant, user sequence is the second Messages API request's `messages` array.